An IT administrator named Viktor received a ticket from the marketing team: "Will Claude connect to the tools we already pay for?" He needs a definite list to compare against the company's subscriptions.

Anthropic's Marketing plugin integrates with outside tools through MCP servers, and it works with ten of them: Slack, Canva, Figma, HubSpot, Amplitude, Notion, Ahrefs, Similarweb, Klaviyo and Supermetrics. Viktor can check each name against what the team uses and reply with the overlap.

The ticket has a follow-up from a marketer who saw an unfamiliar placeholder in the plugin and is unsure which tools are hooked up. The plugin's `CONNECTORS.md` file is the place for both concerns: it is where to look when placeholders are unfamiliar or when someone needs to check which tools are connected. The plugin is published in the GitHub repository anthropics/knowledge-work-plugins.